MCP (Model Context Protocol) releases do not wait for late proposals, so authors who miss the cutoff need to know what survives. A passed acceptance vote does: the proposal stays Accepted and is tracked for a later release with no revote, unless it is materially redesigned, which brings renewed review. An undecided proposal goes back into the queue with its status unchanged. Inclusion later still depends on readiness and that cycle's scope. These are the soft freeze deferral rules of SEP-3398, accepted on 2026-10-14.